Halfway through a whiteboard diagram, the developer of a wedding-seating planner gets stuck. She knows keyless Claude API access needs a registered identity provider, a non-human identity, and a rule linking them, but not which to build first or how to tell whether they work together.

The **Connect workload** wizard settles the ordering. In the Claude Console, she opens the Workload identity page (`platform.claude.com/keys/workload-identity`) and selects **Connect workload**; setup requires the admin role. One guided flow creates all three Workload Identity Federation resources: the federation issuer (her OIDC provider), the service account (the identity her workload acts as), and the federation rule (which binds the two). The wizard then verifies the connection end to end.

If she later prefers scripts to clicking, the Admin API manages the same resources programmatically.